A people-operations analyst at a retail chain prepares hiring numbers for a monthly leadership meeting. The figures and reports she relies on are in Gem, and she wants to know whether she can ask about them, and tidy up their display, from Claude.

Gem's listing in the Claude marketplace says the Gem MCP, its connection between Gem data and Claude, lets users "query hiring analytics" in natural language. Eight of its listed tools concern analytics and reporting. For metrics there are `get_metrics_catalog` and `query_metrics`. For reports there is `get_saved_report`. Dashboards have `get_dashboard` and `save_dashboard`, and widgets have `get_widget`, `save_widget` and `delete_widget`.

The set therefore includes tools named for saving dashboards and widgets and for deleting a widget, alongside the ones named for fetching and querying. She connects Gem by selecting "Add to Claude" at claude.com/marketplace/plugins/gem.